Pens, notebooks and their vendors all live in one table at a stationery shop, keyed by a text code. The developer is sketching separate lookup functions for goods and for vendors and wonders whether Claude could manage with just one.

A single tool definition on the Claude API covers both, as Anthropic's inventory agent tutorial on `claude-opus-5-6` shows in Python. Its `get_record` tool fetches either kind of record, and `input_schema` describes the input: an object with one string property, `id`, which is required.

```python
get_record: ToolParam = {
    "name": "get_record",
    "description": "Get a product or supplier record by ID.",
    "input_schema": {
        "type": "object",
        "properties": {"id": {"type": "string"}},
        "required": ["id"],
    },
}
```

The request passes `tools=[get_record]`. When Claude calls the tool, the response holds a `tool_use` block, and the code reads the code as `block.input["id"]`. The tutorial's illustrative run fetches product MUG-7 and supplier SUP-2 through this one tool.